A support engineer at a software vendor gets a ticket: the job that looks up a tunnel's secret failed with "403" and nothing else, because the error handler logs only the status number.

The job calls Reveal Tunnel Token in the Claude Admin API, `POST /v1/organizations/tunnels/{tunnel_id}/reveal_token`, which returns an MCP tunnel's connection token. This endpoint lists one specific error code, `sandbox_egress_restricted`, which arrives with HTTP status 403. The code is found in the response body, as the value of `error.details.error_code`.

He should extend the handler to read and log that field. The status alone does not settle the question, since any method can also return the general HTTP errors, so the handler needs a path for those as well.

The endpoint is deprecated, will be removed after a migration window, and is superseded by `/v1/tunnels` on the Claude API.